**I was told Claude's citations treat each PDF page as one big chunk, since the results come back as page numbers. Is that how it works?**

Not quite: chunking and location format are separate things. For the PDF document type in the Claude API citations feature, the API extracts the file's text and splits it into sentences, the same unit it uses for plain text. Only the way a citation reports its location differs: PDF citations give page numbers, and those start counting at 1, while plain text citations give 0-indexed character indices.

The PDF type fits files that contain text content. A scanned PDF with no extractable text can't be cited, because Claude can't cite images.